**After editing a worker, refresh the orchestrator**

Whenever you change a worker agent's definition in a Claude Managed Agents (beta) multiagent team, follow the edit by updating the orchestrator, the agent that delegates to it, or by creating the orchestrator again. Editing the worker alone is insufficient. The reason is that the orchestrator's list of workers is captured only at its creation or update time. That captured list is `predefined_agents`, found under `subagents` in the orchestrator's `multiagent` block.